**Caching MCP feature lists with less reliance on push notifications**

An MCP (Model Context Protocol) client can avoid fetching a server's tool or prompt list repeatedly if it knows how long its earlier copy counts as fresh. Having that period stated by the server also reduces the client's dependence on server-push notifications, and it does so without breaking backward compatibility. The mechanism is the time-to-live, or TTL, carried in the `ttlMs` field and defined by SEP-2549 (created 2026-04-09, Final status). Later changes to the protocol are found in the MCP specification's changelog.